The `/write-query` skill in Anthropic's Data Analyst plugin has four performance rules about subqueries and joins. It says to prefer `EXISTS` over `IN` for subqueries with large result sets. It asks for the appropriate JOIN type, which means not using LEFT JOIN when INNER JOIN is correct. Correlated subqueries are to be avoided when a JOIN or window function works. The skill also tells Claude to be mindful of exploding joins, meaning many-to-many joins.